**Which events can carry `evaluated_permission: ask`**

`evaluated_permission` with the value `ask` marks a tool call that needs the client's decision. In a Claude Managed Agents (beta) session with async tools, where the agent works while calls are open, it can appear on `agent.tool_use`, `agent.mcp_tool_use` or `agent.custom_tool_use`. The client reviews the call, goes on reading the event stream during the review, and sends a `user.tool_confirmation` event containing the decision. The field is spelled `evaluatedPermission` in Java and PHP and `EvaluatedPermission` in C# and Go.